A local Claude Code session, meaning one you start yourself in your terminal or IDE, stays outside your projects. A project is an ongoing conversation where Claude starts a thread for each task (public beta on Pro, Max, Ultra, Team, and Enterprise plans). The separation isn't final for the work itself: you can bring the local session's work into a project, and the same is possible for a cloud session you started yourself.